The Organization Admin role is the central prerequisite for applying from a vendor's link in the Verification Portal, Anthropic's site for program applications such as Enterprise Frontier Safeguards (beta). The applicant must hold the role in the company's organization on the Claude API, and also in each organization already linked to that one in the portal. An individual account can't apply. The applicant also has to sign in with a work email address on the company's domain.